It is late on Friday, and Tomasz, the database administrator for a chain of garden centers, is partway through moving the inventory database off SQL Server. The job won't be done today. If he closes everything and goes home, will Monday mean starting from scratch?

He is using AWS Transform, a plugin from the Claude plugin marketplace, and he started the work with the prompt "convert SQL Server to Aurora". The plugin persists state between sessions, meaning that it keeps track of where the work stands after a session ends. A user can therefore resume a migration where they left off.

This matters because AWS Transform's workflows have several phases: assess, plan, transform, and validate. Tomasz can end Friday's session in the middle of that sequence and continue from the same point on Monday.